**`content` goes back whole and in order**

The `content` array of each Claude API response is returned in full on later requests, in its original order, when the model has preserved thinking (Claude Opus 5.6, for instance). That includes thinking blocks with empty text: their `signature` holds the reasoning in encrypted form, so they are complete. Serializers, filters, and stream parsers are the kinds of code that can break this. A separate rule governs any turn containing a `fallback` block.